A 400-page PDF was over the cap of 100 images or PDF pages that a single Claude API request could carry before March 13, 2026. On that date the cap grew to 600 for requests using the 1M token context window, which put a page count of 400 within range. This cap on images and PDF pages per request is called the media limit.